**Did the plugin load, and what did it bring?**

Having installed `my-first-plugin` from `my-marketplace` in Claude Code, you may want proof on two points. Whether it is installed and enabled shows up as `my-first-plugin@my-marketplace` with `Status: ✔ enabled`, which comes from listing installed plugins. What it contributed shows up in a `Component inventory`, such as `Skills (1)  hello` for a single skill, which comes from viewing the plugin's details. The matching commands, in that order, are:

```bash
claude plugin list
claude plugin details my-first-plugin
```